**Comparison: `safeguards_storage` and `transcripts_storage` in the Anthropic Terraform provider**

The `anthropic_beta_workspace` resource of the Anthropic Terraform provider, now in public beta, has two storage attributes under `inference_data_privacy`. Their schemas have the same shape, but they govern different data.

| | `safeguards_storage` | `transcripts_storage` |
|---|---|---|
| Data covered | What Anthropic's safeguards systems retain for the workspace | Copies of transcripts and cases (Anthropic's safety findings about them) |
| Optional nested attributes | `external`, `internal`, `none` | `external`, `internal`, `none` |
| Meaning of `internal` | No External Storage; data goes to Anthropic's storage or, on a cloud provider's platform, to that provider's storage | No External Storage, so no copies are made |
| New workspace, argument omitted | `internal` (`none` with zero data retention) | `internal` |
| Existing workspace, argument omitted | Keeps its value | Keeps its value |

In both attributes, `internal` and `none` appear in the schema without any arguments of their own. The `external` attribute differs, because it carries `external_storage_id`, which names the External Storage that receives the data once the attach takes effect.

The last row of the table concerns workspaces that already exist. Such a workspace can be brought into the resource with the `terraform import` command, which identifies it by its workspace ID:

```shell
terraform import anthropic_beta_workspace.example_beta_workspace '<workspace_id>'
```

The `anthropic_workspace` resource manages the same workspace as `anthropic_beta_workspace`, so a workspace should be managed with one of the two types and not both.